Kwame manages tooling for a university research lab and wants to choose which model answers in the lab's Slack workspace. He is unsure whether he must name one exact model.

He has two options. In the Anthropic Terraform provider, `settings.model` on the `anthropic_beta_claude_tag_slack_workspace` resource is the model Claude uses. It is a string that takes either the identifier of a model or the name of a model line. Either way, the organization must be entitled to it for Claude Tag, so Kwame first checks what the lab's organization is entitled to for Claude Tag.

Null clears `model`, and the value is then inherited. If someone already chose a model in claude.ai, the first apply clears it when `settings` leaves `model` out, and the plan does not list that change. Importing the workspace and running a plan shows the stored value.